A fraud investigator at a retailer finds a copy of the company's sign-in page online. Removing it is possible, but she wants to know who is behind it and what else they operate. Outtake's Recon Agent, an autonomous cyber investigator built on Claude, is designed for that question: it investigates the full network behind an impersonation instead of just taking down the cloned login page.

As Anthropic described it in July 2026, the agent gathers and classifies evidence from the impersonation event. It follows those leads to connected infrastructure, for example a fake Telegram account presenting itself as “Customer Support,” and maps the adversarial network in a graph. Its final step is a report that explains the investigation process, profiles the threat actor, and reconstructs a timeline of what the attacker did.